**Q: My travel server has activities for lots of cities and categories. Do I really have to publish a separate MCP resource for every combination?**

You don't. Model Context Protocol (MCP) resources support two discovery patterns, and the second one fits your case.

Direct resources are fixed URIs that point to specific data. `calendar://events/2027-06`, which returns calendar availability for June 2027, is one.

Resource templates are parameterized URIs for flexible queries. You could define a single template, `travel://activities/{city}/{category}`, that returns activities by city and category. Filling in the parameters produces a concrete URI: `travel://activities/Barcelona/museums` returns all museums in Barcelona.

Use a direct resource for one specific piece of data and a template when the data varies by parameters such as city and category.